Faced with a requested field it could not find, Claude Haiku 5.5 flagged the absence instead of filling it in: the filing or release date for Apple's Q3 FY2023 statements was marked "Not explicitly stated in the provided document excerpt". The neighboring fields were completed, covering document type, fiscal quarter, scope and a period ending July 1, 2023. This extraction, made from PDF pages sent as images, is part of the sample output in the Claude Cookbook recipe "Using Haiku as a sub-agent".